**New to this. People on my team keep saying TTFT, TTLT and OTPS about our Claude calls. What's the difference?**

Those are the three measures of latency used in the Claude Cookbook notebook "Latency Optimization on the Claude API."

- **Time to first token (TTFT)** is how long it takes before you see any response from the model.
- **Time to last token (TTLT)** is how long it takes to get the entire final response.
- **Output tokens per second (OTPS)** is the rate at which the response is generated between the first token and the last.

In short, TTFT marks when the answer starts, TTLT marks when it is complete, and OTPS describes the pace in between. The notebook covers levers for improving all three.